**`#compact_before_next_turn` and `compactBeforeNextTurn()`: manual timing**

`#compact_before_next_turn` (Claude Ruby SDK) and `runner.compactBeforeNextTurn()` (Claude TypeScript SDK) are called on a tool runner when the developer wants to decide when the conversation is compacted, meaning summarized. They are the alternative to automatic compaction, which is configured with a token threshold under `context_management`. Both are the options to use for manual timing on API version `2026-10-21`, where the tool runner's client-side compaction is removed.